# How to change one data control on a Google-managed project

These steps use the Claude API's beta Data Controls endpoints, which manage encryption keys and storage buckets for a Google Cloud project running Claude on Google Cloud's Agent Platform.

**1. Read the current settings.** Send a GET request to the project's data controls path. Reading and updating share this path, so only the method differs between them.

```
GET /v1/organizations/providers/google/projects/{project_number}/data_controls
```

**2. Choose what to send.** An update carries `cmek`, `storage`, or both. The `cmek` value is the customer-managed encryption key control, and `storage` is the customer-owned storage control. To change only the key, send `cmek` alone; the omitted storage control keeps its present configuration. The reverse holds when you send only `storage`.

**3. Post the update.** Use POST on the same path.

```
POST /v1/organizations/providers/google/projects/{project_number}/data_controls
```

This call, Update Google-Managed Project Data Controls, can turn a control on, turn it off, or change the key or bucket set for a region. Regions follow the same rule as controls, so a region you do not mention stays as it was.

**4. Check the regions.** Read the project again with GET and look at the per-region status. The key control reports it as `BetaGoogleManagedProjectCMEKRegionStatus`, and the storage control reports it as `BetaGoogleManagedProjectStorageRegionStatus`. Each of these types has five variants, among them not configured, pending and active. On the storage side, for instance, those three are named `BetaGoogleManagedProjectStorageRegionNotConfigured`, `BetaGoogleManagedProjectStorageRegionPending` and `BetaGoogleManagedProjectStorageRegionActive`.